**What jobs does Semrush's Claude plugin claim to handle?**

Seven are named in the Semrush listing on the Claude marketplace. According to that listing, users can target the right keywords, audit domains, track competitor performance, close backlink gaps and fix technical issues. It adds two more: tracking paid search moves and catching market shifts early. Backlinks are links that point to a site from other sites. These jobs are the listing's own description of what the Semrush plugin lets a user do, and it presents them as resting on Semrush data about keywords, domain profiles, geo databases and backlinks.